The complete account of findings and changes comes last, so an application should not expect a file fix from claude-opus-5-6 in a single Messages API response. Earlier exchanges carry a request to view and its result, and then, when an edit is made, a request to edit and its result. Claude explains only after it has examined the files and possibly modified them. This back-and-forth between application and model is the flow of the text editor tool.